A freelance .NET developer builds a menu-description generator for two restaurant groups and keeps each customer's Claude login saved on disk under its own name. Her shell also exports a general key for experiments. To make sure the right customer's login is picked, she has been opening a clean terminal before each run.

Those saved logins are profiles, and the C# SDK v13 (package `Anthropic` 13.0.0, Claude API version `2026-10-21`) lets a profile named in code take priority:

```csharp
AnthropicCredentials.Resolve(profile: "name")
```

In v13 this call returns the named profile's credentials even when `ANTHROPIC_API_KEY` or `ANTHROPIC_AUTH_TOKEN` is set. It matches the client's general rule that a credential passed in code is used and the environment is ignored. She can leave her exported key in place and pass each customer's profile name. The client holds one credential, so setting a second one throws an `ArgumentException`.